A hotel chain's guest-messaging service, written in Go, suddenly mishandles session data from its self-hosted Claude Managed Agents server. At the same moment, new guest chats and replies start failing with `400` errors. An administrator mentions having put the concierge agent on hold an hour ago.

A self-hosted server lets an agent be paused, and pausing has two effects. While the agent is paused, the `status` of its open sessions is an object instead of a string. In the Go and C# SDKs that field is named `Status`. New sessions, messages, and tool confirmations also return a `400` error.

The developer should make the status-handling code accept both forms, string and object. The service should also allow for those `400` errors during a pause, for example by telling guests that the concierge is unavailable.